**Compose user: do I need Postgres dump tooling too?**

*Question:* Short one. Self-hosted Claude Managed Agents on Docker Compose, upgrading to 0.20.0. Is `pg_dump` on my prerequisites list?

*Answer:* No. `pg_dump` is listed as a prerequisite only for deployments on Kubernetes. On the machine where you run a Compose upgrade, you need two things:

- The new release's archive, which is a `.tar.gz` file.
- `age`, an encryption tool that the backup commands rely on, at version 1.4.0 or later.

Those two items apply to Kubernetes as well, where `pg_dump` is added as a third. If `age` is already installed, confirm that it isn't older than 1.4.0.